# Code review: a Python chat helper for Claude tool use on Amazon Bedrock

**Submitted code.** Here `parts` is the list of content parts in Claude's response, and `chat`, `add_assistant_message`, `add_user_message` and `run_tools` are the author's own helpers.

```python
# end of chat()
return parts[0]["text"], parts

# caller
text, parts = chat(messages, tools=[get_current_datetime_schema])
add_assistant_message(messages, parts)
add_user_message(messages, run_tools(parts))
```

**Comment 1: text extraction is fragile.** `parts[0]["text"]` assumes that the first part always holds text. Collecting every part that has a `"text"` key and joining them with newlines is more robust.

**Comment 2: the caller cannot tell why Claude stopped.** The helper drops the stop reason. Please return one dictionary with all three pieces:

```python
def chat(messages, tools=None, system=None, **kwargs):
    # ... existing code ...

    return {
        "parts": parts,
        "stop_reason": response["stopReason"],
        "text": "\n".join([p["text"] for p in parts if "text" in p])
    }
```

**Comment 3: tool results are appended unconditionally.** Ask "What is 1+1?" and, when Claude replies with no tool call, the last line of the caller pushes an empty message into the conversation history. A stop reason of `"end_turn"` says that the model has finished generating its response, so no tool work is pending. Guard the step so that it runs only for a tool request:

```python
result = chat(messages, tools=[get_current_datetime_schema])
add_assistant_message(messages, result["parts"])
if result["stop_reason"] == "tool_use":
    add_user_message(messages, run_tools(result["parts"]))
```

After the results are added, the caller still needs to send the messages to Claude again, so this logic belongs inside a loop. Requesting changes on all three points.